**Q: Will I find EBITDA margin or revenue growth already worked out in the S&P tear-sheet skill's `financials.csv`?**

You shouldn't. The tear-sheet skill in the S&P Global plugin applies a "Raw values only" rule to its intermediate data files: they store values as the S&P Global tools returned them. Claude is told not to pre-compute margins, growth rates or other derived metrics in those files. That work belongs to Step 3b, Calculate Derived Metrics, a calculation-only pass that runs after data collection is complete and makes no new MCP queries. Its results are written to `/tmp/tear-sheet/calculations.csv`, with the columns `metric,value,formula,components`, so that file is the place to look for a computed margin or growth rate.